The cold-start interview skill in Anthropic's legal-clinic plugin, the one-time setup run by a law school clinic's supervising professor, asks for materials as it goes. Its target is ten to twenty documents across the interview, and it tells the professor that more is better. Examples include the handbook, filing guides, local rules, intake forms, example case files, sample motions the clinic has filed and sample client letters. The skill is templates-first: when the professor uploads a document, it reads that document and matches the format, rather than asking for a description.